Six engineers at a payments startup use Claude Code, and each explains the team's conventions to it in their own words. Nadia, the tech lead, sees the result in review: inconsistent error handling and code placed in the wrong layer. Her workaround so far is a wiki page that people forget to copy from.

CLAUDE.md files are the Claude Code feature for this. They hold user-defined instructions and rules, such as coding standards, project architecture and workflows. The developer writes them and checks them into source control, so the rules live with the code.

Nadia writes one describing the error-handling standard, the layers of the service and the steps for opening a pull request, then commits it to the repository. CLAUDE.md is distinct from auto memory, Claude Code's other memory system, which holds learnings that Claude writes itself.